The MCP Inspector, included in the Python MCP (Model Context Protocol) SDK, can run several tools in sequence to verify that they work together. As an example, run an `edit_document` tool with `doc_id` set to `deposition.md`, `old_str` set to "This" and `new_str` set to "A report". Next, run `read_doc_contents` with the same document ID. Returned text starting "A report deposition covers" confirms that the edit was applied.